`ANTHROPIC_IDENTITY_TOKEN_FILE` gets a fresh read from the Anthropic SDK on every Workload Identity Federation exchange, the step that swaps an identity provider's JWT for a short-lived Claude API token. As a result, rotated projected tokens are picked up automatically. Kubernetes service-account tokens illustrate the case, because they rotate well before their `exp`. The file still has to hold a new token before each refresh when the JWT has a `jti` claim, which is single-use by default.